A homework-help platform wants to tag its Claude requests with an identifier for each of its users, and those requests run from an AWS account. The company has two Anthropic organizations, and the developer can sign in to both.

The purpose of the link decides which organization to use in Anthropic's Verification Portal:

- **To send user profile IDs:** link from the organization that creates your user profiles.
- **For a program:** link from the organization that has the program or is applying for it.
- **For both, from two organizations:** ask your account team which to use.

Here the goal is user profile IDs, so the developer selects the organization that creates the profiles. If the other organization were also applying for a program with the same account, the choice would go to the account team. You can't move the account to another organization yourself later.